**`anthropic.omit` in a Python prefix check loop**

`anthropic.omit`, in the Anthropic Python SDK, leaves a parameter out of a request. Passing it for `system` on every turn except the last changes the prefix (the content before each thinking block) on purpose:

```python
messages = []
for turn, user_turn in enumerate(user_turns, start=1):
    messages.append({"role": "user", "content": user_turn})
    response = client.beta.messages.create(
        model="claude-opus-5-6",
        max_tokens=16000,
        thinking={
            "type": "adaptive",
            "block_binding": {"prefix_mismatch_behavior": "drop_block"},
        },
        system="Answer briefly." if turn == len(user_turns) else anthropic.omit,
        messages=messages,
        betas=["thinking-binding-controls-2026-08-01"],
    )
    messages.append({"role": "assistant", "content": response.content})
    entries = response.input_transformations or []
```

Here `client` is `anthropic.Anthropic()` and `user_turns` is a list of prompts. The `entries` list holds the beta report of dropped thinking blocks to inspect.